**When the newest messages of a conversation never get cached**

Suppose an app on the Messages API caches a chat with Claude, yet the most recent messages are never cached as the chat gets longer. A likely cause is that the caching boundary was pinned by hand to a single message. The API caches from the beginning of the request up to that boundary and nothing beyond it, and every new turn adds messages past that point. The boundary in question is the `cache_control` marker used by prompt caching, and for a growing conversation it has to keep moving to the end.